Priya runs IT for a logistics company on a Claude Enterprise plan. Her warehouse supervisors should use one outside tool freely, confirm each action in a second, and never see a third. A custom role handles this through connector permissions, which control the connectors (links between Claude and outside tools) that the role can use.

She goes to Organization settings > Roles, opens the supervisors' role and selects the Connectors tab. Every connector the organization has added has a dropdown with four options. "Always allow" makes every tool available and lets members set their own approval to "Always allow." "Needs approval" makes every tool available, but members confirm each call. "Blocked" hides the connector from members with that role. Those three levels apply to every tool on the connector, while "Custom" lets her set each tool individually. The permissions apply to members whose role is set to "Custom."